A recipe planning agent mixes page retrieval with its own pantry lookup tool. The developer set `max_uses` to 5 on Claude's web fetch tool, and she is puzzled when a request hits the limit after only two fetches of its own.

The limit covers a turn, and one turn may stretch over several Messages API requests. A request continues the current turn in two cases: it resumes after `pause_turn`, or its last message holds nothing but `tool_result` blocks. Her pantry replies are the second case, so three fetches from earlier requests had already been counted.

Earlier fetches are exempt when Claude ran them from code execution through dynamic filtering, the code-based content filtering in `web_fetch_20260209` and later. Turns resumed with a resumption token (Resumable Messages, beta) are counted per request. She should size `max_uses` for the whole tool loop.